A research coordinator at an agricultural cooperative wants Claude in the crop-analysis Slack channel to use a particular model, while other channels stay as they are. The Claude Tag setting for this is `model`, sent inside `settings` on the beta Claude API request `POST /v1/organizations/claude_tag/slack_channels`. It is a string of 1 to 128 characters and accepts either a model's identifier or the name of a model line, as long as the organization is entitled to it for Claude Tag. The coordinator should therefore pick from what the cooperative is entitled to. Sending null clears the channel's choice. Where no settings level, such as the channel or its workspace, sets a model, Claude uses the product's default model.